A blank iframe with nothing in the host's console is how MCP-app widgets (chat UI served by an MCP server) were seen to fail when they hit a sandbox restriction. Hosts like claude.ai and Claude Desktop place each widget in a sandboxed `<iframe>`, where sandbox attributes and CSP (Content Security Policy) rules limit its behavior, and the resulting error is written only to that iframe's devtools console. These failures and their fixes are collected in the iframe-sandbox reference of the `build-mcp-app` skill, part of Anthropic's mcp-server-dev plugin, which says each listed item failed silently this way until it was fixed.